Choosing between the Messages API and Managed Agents does not narrow the set of models that can work with remote Model Context Protocol (MCP) servers. On the Claude API, on Claude Platform on AWS, and on Claude Models on Google Cloud (Anthropic managed), both APIs support this for all models. The feature that provides the connection is the MCP connector, and its status is beta whichever model is selected.